**Q: I figured I'd launch our Zoom Team Chat bot on plain HTTP and switch to HTTPS later. Zoom will still accept the endpoint, won't it?**

No. The Team Chat troubleshooting guide in the partner-built Zoom plugin, part of the anthropics/knowledge-work-plugins repository, states that production must use HTTPS because Zoom rejects HTTP endpoints.

Using HTTP instead of HTTPS is one of the common causes the guide gives for an app that works locally but not in production. The others on that list are unset environment variables, port binding issues and loading the wrong `.env` file, so those are worth checking if the app still fails after moving to HTTPS.